# Troubleshooting: a 400 error when requesting thinking titles

**Symptom.** A Messages API request for thinking titles, the beta status lines that Claude streams while it thinks, fails with a 400 error.

**Check whether the beta header is present.** A working request streams, sets `thinking.display` to `"titles"`, and sends `thinking-display-titles-2026-12-01`. Leaving out the header while asking for `"titles"` produces a 400 error. Add the header and retry.

**Check the endpoint and model.** On Amazon Bedrock's `bedrock-runtime` endpoint, four models are listed as beta for titles with a caveat: Claude Opus 4.6, Claude Opus 4.5, Claude Sonnet 4.6 and Claude Haiku 4.5. These Claude 4.6 and earlier models might reject the beta header with a 400 error. If that happens, omit the header and choose another display value.

The caveat does not apply to the other models that have titles in beta on `bedrock-runtime`:

- Claude Fable 5.2, Fable 5.1 and Fable 5
- Claude Mythos 5.2 and Mythos 5.1
- Claude Opus 5.6, Opus 5.5, Opus 5, Opus 4.8 and Opus 4.7
- Claude Sonnet 5.6, Sonnet 5.5 and Sonnet 5
- Claude Haiku 5.5

**Check whether the organization is HIPAA-enabled.** Thinking titles are not eligible for HIPAA. Any request from a HIPAA-enabled organization that carries `thinking-display-titles-2026-12-01` returns a 400 error, because the header itself triggers the rejection. Such an organization should drop the header and set a display value other than `"titles"`.